**One line item in sequence, from arrival to quote**

Chain 1 of the claude-for-manufacturing plugin (anthropics/claude-plugins-official) runs from RFQ, or request for quotation, to quote. Its intake form, a handoff contract at version 7, passes from the `customer-inquiry-intake` skill to the `quote-build` skill. The stages below follow a line for a new revision of a part the plant has made before.

**Arrival.** The form records `received_at` as a timestamp with its time zone. The field is required because quote turnaround, the metric this chain ships against, is driven by it.

**Classification.** The line receives a `geometry_path`, one of `C2`, `C1`, `B`, `A` or `none`, based on what the package actually holds. The value determines what the `rfq-to-quote` skill can do at its design step. Nothing is built during classification, and a line never gets the label of a path it does not match. A new revision with a drawing is `C2` (built from the drawing) and not `B` (adapted from another part's named model), because the drawing is the geometry.

**Recommendation.** The line can carry a `line_recommendation` of `bid` or `no_bid` that applies to it alone, as lines in one RFQ often deserve different answers.

**Step 6.** The earlier revision's routing and actuals are handled here as history. A superseded routing is not a model to adapt.

**Step 7.** Intake has no view of the CAD vault. If a prior model turns up later, `rfq-to-quote` reclassifies the line at this step and says so.

**Quoting.** The required `line_bid_decision` reads `draft`, `confirmed` or `declined`, and nobody but an estimator moves it. `quote-build` quotes the line only when that value is not `declined`.